`allowed_hosts` is an optional list of strings in the Anthropic Terraform provider's `anthropic_beta_environment` resource, found at `config.cloud.networking.limited.allowed_hosts`. It specifies the domains that the container can reach under the `limited` network policy. If the attribute is removed from the configuration, the list keeps its current value.

```terraform
networking = {
  limited = {
    allowed_hosts = ["api.example.com"]
  }
}
```

The host `api.example.com` is a sample value.